**Q: My teammate says Claude Code's `/ship` can never merge a PR by itself because merging is blocked. Can I rely on that?**

Not completely. During a watch (Claude's ongoing work on a pull request after `/ship` or `/steward`), Claude Code does block some commands when Claude acts without a message from you. Those are Claude's direct `gh` and `git` commands that merge the pull request, approve it, turn on auto-merge, or force-push.

"Never" is too strong, for two reasons. The watch uses your code host sign-ins, so it could still merge a pull request that your repository's branch rules let you merge without another person's approval. A setting in your session, such as a permission rule or a hook, can also let commands past the limits.